**Matching exercise: pair each observation with its cause**

Below are five things a developer notices in the Anthropic Java SDK for the Claude API. Match each to a lettered explanation.

*Observations*

1. `AnthropicBeta.of("some-new-beta-2026-01-01")` compiles although the SDK has no such constant.
2. Fields are represented as `JsonField<T>`, not plain `T`.
3. The library contains no data classes.
4. The compiler never demands a `catch` for an SDK exception.
5. A minor release altered a technically public internal in an incompatible way.

*Explanations*

- **A.** Adding a field to such a class is not backwards compatible, and the SDK avoids a breaking change with every added field.
- **B.** SemVer (semantic versioning) is followed generally, not strictly. Minor versions may break internals that are not intended or documented for external use, and may include changes not expected to impact the vast majority of users in practice.
- **C.** Each enum-like class has an `of(String)` factory that accepts any string, which covers a beta header or model released after the installed SDK version. `Model.of("some-new-model")` works the same way.
- **D.** This representation separates absent from explicitly null values, permits lazy validation of a response against the expected shape, and allows undocumented API functionality to be used.
- **E.** The SDK uses no checked exceptions. They are verbose, they push handling to an abstraction level where nothing can be done, and the function coloring problem makes them tedious to propagate and awkward with lambdas. Kotlin omitted them because they are widely considered a mistake in Java.

*Answers*

Observation 1 matches C, 2 matches D, 3 matches A, 4 matches E, and 5 matches B.